**Distribution routes for a Claude plugin**

Plugin distribution has three routes once a Claude plugin works: your organization, your own marketplace, or Anthropic's directory. Through the organization, an Owner on a Team or Enterprise plan makes the plugin available to members or installed by default. Through your own marketplace, the plugin is listed in a Git repository's `marketplace.json`, and anyone given the URL can add it. Through the directory, the plugin is submitted from the developer portal at https://claude.ai/directory/manage so that people can find and add it on claude.ai.